**How do I give a Claude Managed Agent my GitHub repo to work on? I've created the agent already and I'm calling the REST API directly.**

Mount the repository when you create the session. `POST /v1/sessions` takes a `resources` array, and an entry of type `github_repository` describes the repo. The Managed Agents beta header is needed on the request:

```bash
curl -X POST https://api.anthropic.com/v1/sessions \
  -H "Content-Type: application/json" \
  -H "x-api-key: $ANTHROPIC_API_KEY" \
  -H "anthropic-version: 2026-10-21" \
  -H "anthropic-beta: managed-agents-2026-04-01" \
  -d '{
    "agent": { "type": "agent", "id": "agent_abc123", "version": 1 },
    "environment_id": "env_abc123",
    "async_tools": { "type": "enabled" },
    "resources": [
      {
        "type": "github_repository",
        "url": "https://github.com/owner/repo",
        "mount_path": "/workspace/repo",
        "authorization_token": "ghp_...",
        "checkout": { "type": "branch", "name": "feature-branch" }
      }
    ]
  }'
```

Swap in your own agent ID, environment ID, repository URL, token and branch.